**Question: I'm a developer, not an admin. Can I tune Claude's reviews myself, or does everything go through our admin?**

Some of it is yours to change. In Claude Code Review, you control what reviews flag by committing `REVIEW.md` and `CLAUDE.md` files to the repository, for example to add a check. You do that from GitHub.

Three things need an Owner or Claude Ship admin of your Claude organization: the review level (how thorough each review is), the **Review runs** setting (when reviews run), and which repositories get reviews. Ask them for a move from Standard to Deep or for a new repository to be added.